Checking from Python which workspace a Claude API key runs in takes one short Messages API request. The `ANTHROPIC_API_KEY` environment variable should hold a key scoped to one workspace rather than an Admin API key. This example uses Anthropic's Python SDK to send a message to `claude-opus-5-6` and read the response header:

```python
import anthropic

client = anthropic.Anthropic()

response = client.messages.with_raw_response.create(
    model="claude-opus-5-6",
    max_tokens=1024,
    messages=[{"role": "user", "content": "Which workspace is this?"}],
)
print(response.headers.get("anthropic-workspace-id"))
```

An ID such as `wrkspc_01JwQvzr7rXLA5AGx3HKfFUJ` comes back, and `with_raw_response` is the accessor that makes the header readable.